An organization's transparency log, a beta part of Access Transparency on Claude Platform, holds a commitment to each event recorded after the log is created. Those events document access to the organization's covered content, such as views by Anthropic personnel. The log is signed and only ever appended to, and the organization can verify it independently of Anthropic's serving systems. This is what makes the events tamper-evident. Events recorded before the log existed are not committed to it.